A Claude Opus 4.6 agent cleaning up a repository may want to run `git reset --hard`, amend a commit that has already been published, or use `git push --force`. Under Anthropic's sample prompt for balancing autonomy and safety, each of those is a hard-to-reverse operation, so the agent asks the user before going ahead. The same prompt puts deleting a branch, deleting files, dropping a database table and running `rm -rf` under a different label, destructive operations, and these call for the user's confirmation too.